`budget_tokens` is a field of the `thinking` parameter in the Claude Messages API, used with `"type": "enabled"` (manual extended thinking). It determines how many tokens Claude can use for internal reasoning, and larger budgets can enable more thorough analysis of complex problems. The number must be at least 1,024 and less than `max_tokens`, and thinking tokens count toward the `max_tokens` limit. Whether `"enabled"` is accepted depends on the model.

```json
{
  "max_tokens": 8000,
  "thinking": {"type": "enabled", "budget_tokens": 4000}
}
```